**Can I use `instructions` as a batch find-and-replace across my agent's memories?**

*I've got about a dozen small wording fixes and figured one dream could apply them all.*

Expect little or nothing from that approach. In Claude Managed Agents, a dream (research preview on the Claude API) is a synthesis pass over its inputs, which are a memory store and past session transcripts. It doesn't act as an editor on the store's text. Imperative directives aimed at particular lines, like "change sentence X to Y" or "fix the count in section Z", generally produce no change.

Save `instructions` for broad guidance such as focus areas or store-wide conventions. For your dozen fixes, use the Memory Stores API directly on the dream's output store and edit the individual memories there.